A backend developer at an accounting firm has an agent that works through a long reconciliation, waits for a reviewer overnight, and must continue the next morning. He assumes he will have to build a database of save-points.

Claude Managed Agents makes that unnecessary, because it works in terms of events instead of request/response. A session, meaning one run of an agent, is an ongoing stream of events: every model call, tool call, and result is appended to a log that lives outside the process running the agent. He gets real-time updates as events stream in, and he can resume any session later with no database or save-points to manage.

When a session goes idle, its container is checkpointed, so work picks up from where it paused. History is preserved between interactions unless the session is deleted.